"The path to an AI-native SDLC" (Anthropic, December 17, 2026) expands on the earlier AI-native SDLC playbook, and its authors gave two reasons for writing it. First, Anthropic had worked with more teams with different levels of maturity, tech debt, budget and organizational structure. Second, it had launched Claude Ship and made significant updates to Claude Security. The authors said the original article and the free Claude Academy course remain the best place to understand the final state of an AI-native software development lifecycle, while the new article addresses "how do we get started?"